**How to prepare a call to the Zoom AI Companion API**

These steps follow `ai-companion.md`, a reference file in the rest-api skill of the Zoom plugin for Claude, found in Anthropic's knowledge-work-plugins repository.

1. **Look up the endpoint in the reference file.** The file says it should be used for endpoint discovery and inventory. It lists `GET /aic/users/{userId}/conversation_archive`, summarized as "Get AI Companion conversation archives." That operation appears under the Archive tag, and its operation ID, the name that identifies it, is `GetAICconversationarchives`.

2. **Start from the base URL.** Requests to the Zoom AI Companion API build on `https://api.zoom.us/v2`.

3. **Confirm the scopes before implementing anything.** A scope is a named permission that an app needs in order to call an operation. The reference warns that scope names are defined per operation and frequently use granular scope names, and it directs developers to the operation's page on the Zoom API Hub for the exact ones. For authentication details, it links to a separate file, `authentication.md`.

4. **Turn to the examples only for orchestration.** The skill's `../examples/` folder is meant for orchestration patterns. The reference states that the folder is not the canonical source of path names, so the path in step 1 should come from the inventory and not be copied from an example.